An install that leaves out optional dependencies also leaves out the native Claude Code binary that the TypeScript Agent SDK normally bundles. With nothing to launch, the SDK throws `Native CLI binary for <platform>-<arch> not found`. In that situation, install Claude Code separately and tell the SDK where the `claude` binary is. The option that takes this path is `pathToClaudeCodeExecutable`, passed in the `options` object of `query()`, as in `options: { pathToClaudeCodeExecutable: "/path/to/claude" }` with your real path substituted.